A single line reading "Revenue — USD 214,000" misleads when USD 86,000 of it is invoices and USD 128,000 is open pipeline, meaning CRM deals that have not closed. Owners make hiring plans from such figures, and a forecast formatted like revenue looks like cash already received. For that reason the gotchas file of the growth-pulse skill, in Anthropic's small-business plugin, has Claude list invoiced revenue separately from open and weighted pipeline and mark the forecast as a forecast on every occasion.